Fixed weights do not mean that observable behavior can never shift. A Claude model ID such as `claude-opus-4-7` (Claude Opus 4.7) keeps the same weights, yet minor behavioral differences can occasionally appear without any change to the ID. When a developer notices unexpected differences on an ID that had been stable, the likeliest cause is an update to the components around the model, which include sampling logic, safety classifiers and the request router. Those components make up the serving infrastructure.